**Can I just read the MCP tunnel chart version and image digests from the registry? If cosign passes, they should be fine.**

A passing signature isn't enough, because older signed releases also pass the check. For a Claude Enterprise MCP tunnel, take the chart version and the three digests (chart, `tunnel-gateway`, and `tunnel-client`) from the MCP tunnel releases page, not from the registry. Each digest starts with `sha256:`, and you use these values in the verification commands and in later install steps.

The releases page also gives the new value for cosign's `--certificate-identity-regexp` if the signing identity changes.

If you built images for a forward proxy on a different release from the one you're verifying, build them again on this release.